`/plugins`, typed in the prompt box of the Claude Code panel in VS Code, opens **Manage plugins**. On its **Plugins** tab, search for the plugin you want and click **Install**, then choose **Install for you**, **Install for this project**, or **Install locally**. If no plugins are listed, first add `anthropics/claude-plugins-official` on the **Marketplaces** tab.